An account team at Anthropic can answer several setup questions about user profiles, the Claude Platform records that attribute Claude API requests to individual end customers. Ask it before creating any profiles if your end users, the people outside your company who use your product or service, cannot direct or prompt the model. It can also tell you whether the requirement for zero data retention (ZDR) terms applies to the models you offer, and by what date to set up user profiles.